An issuer URL without a path component, for example `https://auth.example.com`, has two well-known endpoints in Model Context Protocol (MCP) authorization server metadata discovery. According to the 2026-07-28 MCP specification, clients MUST try them. The OAuth 2.0 Authorization Server Metadata endpoint is listed as number one and the OpenID Connect Discovery 1.0 endpoint as number two:

```
https://auth.example.com/.well-known/oauth-authorization-server
https://auth.example.com/.well-known/openid-configuration
```